The Access Transparency transparency log (beta) is the signed, append-only record of an organization's Access Transparency events on Claude Platform. It is read through the Compliance API. Requests to it use the same key and the same scope that the organization already uses for the Activity Feed: a Compliance Access Key with the `read:compliance_activities` scope.